Can the workload get an identity token from its provider? Is that provider OIDC-capable, with a JWKS endpoint (its public signing keys) that is reachable, or, for an air-gapped cluster, a JWKS document available to paste? Does the person doing the configuration hold the admin role in the Anthropic organization? Each answer has to be yes, because these are the requirements for setting up Workload Identity Federation with the Claude API.